AfterShip Channels for TikTok Shop, a plugin for Claude, has a group of tools for stores, products and orders. The group includes `get-ecommerce-categories`, `get-ecommerce-stores`, `get-sales-channel-stores`, `get-products`, `get-product-listings`, `get-orders` and `get-tiktok-shop-performance`. Two further tools sit alongside them in the plugin's Claude marketplace listing: `smart-list-products` and `get-smart-list-result`. Together these are nine of the plugin's 24 tools.